A freelance developer is building a booking tool for a yoga studio that creates Zoom meetings, signs up attendees and cleans up old recordings. She knows Zoom caps some calls more tightly than others but cannot tell which of hers are the tight ones.

Zoom groups endpoints into rate-limit categories, and the rate-limits reference in the Zoom Plugin, a partner-built Claude plugin in Anthropic's knowledge-work-plugins repository, gives examples of each:

- Light: Add Meeting Registrant, Get A Meeting, Get Meeting Recordings, Update A Meeting, Delete Meeting Recordings
- Medium: Create Meeting, Get Past Meeting Participants, List All Recordings, List Meetings, List Webinars
- Heavy: Get Daily Usage Report, List Devices

For her tool, signing up attendees and deleting recordings are Light, while creating a class meeting or listing all recordings is Medium. Heavier categories have lower per-second limits, so she should pace the Medium calls more slowly than the Light ones.